# Porting a map field between Claude SDK languages

A team extracts shipping addresses with Claude structured outputs, which make Claude's JSON follow a schema. The prototype is in Python and declares `address` as a `dict`. Production will run in Java. The same design fails differently in each language.

**What Python does.** A `dict` names no keys, so the Python SDK sends the field as an object with empty `properties`. The API takes that schema without complaint, but Claude can return only `{}` for the field. The TypeScript SDK treats a `z.record()` field the same way.

**What Java does.** The Java SDK raises an error for a map type, and so does the Ruby SDK. The port exposes a flaw that the prototype hid.

**The change to make.** The address keys are known, so declare them. In Python that means a nested Pydantic model, and in TypeScript it means `z.object()`. The target shape in JSON Schema is:

```json
{
  "type": "object",
  "properties": {
    "street": { "type": "string" },
    "unit": { "type": ["string", "null"] },
    "city": { "type": "string" }
  },
  "required": ["street", "unit", "city"],
  "additionalProperties": false
}
```

**Handling the missing unit number.** Many addresses have no unit. Instead of leaving `unit` optional, the schema requires it and permits `null`. Requiring every property and allowing `null` where the input might lack a value is good practice on any model, because it helps avoid losing values. One caution applies to Claude 5.5 and earlier models: each property that allows `null` counts toward their limit on union types.

Had the keys been unknown in advance, an array of items with `key` and `value` properties would replace the map.